The `attributionProject` key, which names the group that a developer's spend is logged under, can be served in a Claude apps gateway policy so that the admin sets the group from the gateway. Creating a policy for this carries a risk: the new policy can replace a developer's current policy or their endpoint-managed settings. Spend logging by group requires Claude Code v2.1.327 or later on each gateway replica and on developers' machines.